`Variant.target` is an optional string in the hillclimb/v2 `state.json`, attached to a `Variant`, which is one of the versions compared in the eval report. Its type is a closed set of four values: `"system_prompt"`, `"skill"`, `"tools"` and `"code"`. A variant stays valid with the field omitted, because `id` is its only required property.

```ts
target?: "system_prompt" | "skill" | "tools" | "code"
```

The values are lowercase, and `"system_prompt"` is spelled with an underscore.